A board-game rules assistant was set up so that its model requests are served from one chosen geography. The developer now wants it to reason harder on tricky rulings and drafts a change that names only the model and the new level of effort.

In Claude Managed Agents, the geography setting is `inference_geo` (`"us"` or `"global"`), nested inside the agent's `model` object. An update with `POST /v1/agents/{id}` that supplies `model` replaces the object's fields with it, `effort` being the sole exception. Supplying `model` without `inference_geo` therefore clears the pin, and each model request then follows the workspace's default inference geo at the time it's served.

To keep the pin, repeat it in the object:

```json
{"model": {"id": "claude-opus-5-6", "effort": "high", "inference_geo": "us"}}
```

An update that omits `model` entirely also leaves the pin in place.